**We automate everything. On Claude Platform, can I hook up our bucket for Enterprise Frontier Safeguards purely through an API, without opening the Console?**

Not entirely. On Claude Platform, customer-owned storage for Enterprise Frontier Safeguards (EFS, in beta) keeps workspace data in a bucket in your own cloud account. One route is to create the bucket, its key, and its roles, then connect them in the Claude Console. The other route uses the Admin API, which lets you register, activate, and attach the bucket. Even on the Admin API route, you still have to get the setup file from the Claude Console.